**Q: `agent` vs. `agents` in the TypeScript Agent SDK options: is one just a typo or alias of the other?**

They are two separate options in the `Options` object for `query()`.

The plural `agents` programmatically defines subagents. It is a record that maps names to `AgentDefinition` objects, and it defaults to `undefined`.

The singular `agent` is a string that names the agent for the main thread. It defines nothing itself: the agent it names must be defined in the `agents` option or in settings. Its default is also `undefined`.

The two can work together. Define an entry in `agents` under a name such as `"reviewer"`, then set `agent: "reviewer"` to use that agent for the main thread.